# Forum thread: "Claude called `wait` and another tool together. Do I sleep first?"

**Question.** My logistics agent uses async tools on the Claude Messages API. A `plan_routes` call is running in the background, and the latest response has `stop_reason` `tool_use` with two blocks:

```json
[
  { "type": "tool_use", "id": "toolu_21", "name": "get_depot", "input": { "depot": "north" } },
  { "type": "tool_use", "id": "toolu_22", "name": "wait", "input": { "timeout_seconds": 120 } }
]
```

Should my code pause for 120 seconds before replying?

**Answer.** No. `wait` arrives like any tool that your application runs, and `timeout_seconds` is an optional input that Claude sets to cap this single wait. The API does nothing with the value, and it doesn't oblige you to pause.

Delaying the answer is called holding, and you hold only when a call is running and the response calls nothing besides `wait`. You meet the first condition and miss the second. A single message answers every call in a response, so a hold would make `get_depot`'s first result late. Reply now:

```json
{ "role": "user", "content": [
  { "type": "tool_result", "tool_use_id": "toolu_21", "content": "North depot: 14 vans." },
  { "type": "tool_result", "tool_use_id": "toolu_22", "content": "No news. The wait ended after 0 seconds." }
] }
```

That second string is Anthropic's recommended wording when the message has no late result and leaves a call running. The number is the whole seconds that you held the call, which is `0` here. Had `plan_routes` already ended, the recommended text would be `No call is running.` The API doesn't check either one.

**Follow-up.** What if the other call is one that my code doesn't execute?

**Answer.** A server tool call or an MCP connector call with no result counts as another tool call, so don't hold in that case either.